# How to set up a personal Slack channel for Claude Tag

With Claude Tag, Claude works in Slack as `@Claude`. A channel holding just the two of you behaves the same as any other channel, and it gives unfinished questions, personal digests, and your own commitments somewhere to live when no team's channel is the right fit. Setup takes three steps.

**1. Create the channel and invite Claude.** Make a new Slack channel and run:

```text
/invite @Claude
```

Leave the channel public unless the work needs to be private, because a public channel lets teammates find the work and join it. The choice doesn't affect whether the channel has memory: public or private, it keeps its own.

**2. Find out what Claude can reach.** Post this question:

```text
@Claude what can you access from this channel?
```

If your work depends on something that isn't available, such as the issue tracker or GitHub, an admin can add that connection. You don't have to wait for one to begin. Scratch questions, digests of other channels, weekly status digests, and thread handoffs all work without any connection.

**3. Save your preferences.** Describe how the channel should behave and ask Claude to remember it:

```text
@Claude remember for this channel: keep replies short, and format digests as tables
```

Later sessions in this channel start from what you saved, so a new thread next week already has the instructions about short replies and table-formatted digests.